An agent on the Claude Messages API sends back different things depending on why tool work interrupted the reply. Sending the tool's output, after executing the tool, answers a call that Claude made; the signal is `stop_reason: "tool_use"`, and any server tool call with no result block yet finishes in a subsequent response. Sending the assistant's own content restarts a server-tool loop that ran out of iterations; the signal is `stop_reason: "pause_turn"`. Under the beta Resumable Messages feature, its procedure replaces both of these.